`agent-sdk-verifier-py` and `agent-sdk-verifier-ts`, the agents in Anthropic's Agent SDK Development Plugin that verify Python and TypeScript Claude Agent SDK applications, each return a report in five parts. It gives an overall status of PASS, PASS WITH WARNINGS or FAIL. It lists critical issues that prevent functionality, warnings about suboptimal patterns, and the checks that passed. Specific recommendations come with references to the SDK documentation.